**`onStartBroadcastResponse`, `onStopBroadcastResponse` and `onGetBroadcastControlStatus`**

`onStartBroadcastResponse`, `onStopBroadcastResponse` and `onGetBroadcastControlStatus` are broadcast streaming callbacks of `IZoomVideoSDKDelegate` in the Zoom Video SDK for Windows. Each is called when the matching response is received: start broadcast, stop broadcast, or get broadcast status. All three take a `bool bSuccess`. The start callback adds a `channelID`, and the status callback adds a `ZoomVideoSDKBroadcastControlStatus`.

```cpp
void onStartBroadcastResponse(bool bSuccess, const zchar_t* channelID) override {
    // Called when start broadcast response received
}

void onStopBroadcastResponse(bool bSuccess) override {
    // Called when stop broadcast response received
}

void onGetBroadcastControlStatus(bool bSuccess,
                                 ZoomVideoSDKBroadcastControlStatus status) override {
    // Called when get broadcast status response received
}
```